Entra Workload Identity on Azure Kubernetes Service (AKS) is verified by running the token exchange from inside a labeled pod. The pod obtains a Microsoft Entra token and exchanges it with Anthropic at `POST /v1/oauth/token`. Success is an HTTP `200` whose `access_token` starts with `sk-ant-oat01-` and whose `expires_in` is given in seconds; that token is used to call the Claude API. Failure is opaque: a `401` `authentication_error` carrying only the message `Authentication failed`.